Priya, an operations analyst at a furniture maker, has been asked for a short note on what her team could do with its Zite data from inside Claude. She wants a count and a rough map of the available actions.

The Zite plugin's page in the Claude marketplace lists 19 tools. Going by their names, they sort into these groups:

- Three for databases, such as `list_databases`.
- Four for tables, such as `get_table_schema`.
- Three for fields, such as `create_field`.
- Six for reading and writing records, such as `query_records` and `update_record`.
- One for aggregations, `aggregate_records`.
- Two for bulk record operations, `bulk_create_records` and `bulk_update_records`.

Those groups add up to 19. Priya's note can say that the Zite plugin for Claude covers databases, tables, fields, records, aggregations and bulk record operations.